`citations` is the field on a `search_result` block that controls whether citations are on for that piece of your content. The general schema marks it optional, but Claude's Managed Agents requires it on each block, and `enabled` should be `true`:

```json
"citations": { "enabled": true }
```

Meeting this requirement doesn't put citations into the output, because `agent.message` events in Managed Agents don't include them.